The MCP reference of the quickdesign skill, in the anthropics/claude-plugins-community repository, describes how QuickDesign's two access paths relate. The CLI path (the local `quickdesign` binary) and the MCP path (the remote server at `https://app.quickdesign.io/api/mcp`) surface mostly the same tools. According to the reference, both hit the same BFF on QuickDesign's backend, with the same identity and the same credit pool. A user therefore does not have to pick one and can connect both.